**Q: The Archil EDGAR workers are polling. How do I kick off research on a few names, and where do the results show up?**

From another terminal, run the demo's `fanout.sh` with one argument per subject, each a company or a person:

```sh
./fanout.sh "Tesla" "Venture Global (NYSE: VG)" "Sanjit Biswas, CEO of Samsara"
```

In this anthropics/claude-quickstarts demo, `fanout.sh` starts one session per argument, on the agent and environment recorded in `claude-lock.json`. Meanwhile `start.sh` streams every sandbox's log. When an analyst finishes, its five-line summary is the last message in the session, and `fanout.sh` prints the command for reading it. The full report is written to the Archil disk at `reports/<session>/report.md`, and any machine that mounts the disk can read it.